**Which tools does the Trainual plugin give Claude? Full list, please.**

The Trainual plugin on the Claude marketplace lists 15 tools. Fourteen start with `fetch_`, and one, `search_content`, is a search tool:

```
fetch_curriculum_assignments
fetch_curriculums
fetch_goals
fetch_groups
fetch_meeting_items
fetch_meeting_transcripts
fetch_meetings
fetch_profile_documents
fetch_responsibilities
fetch_scorecards
fetch_softwares
fetch_update_assignments
fetch_update_templates
fetch_users
search_content
```

Three of the names concern meetings (`fetch_meetings`, `fetch_meeting_items`, `fetch_meeting_transcripts`), two concern curriculums, and two concern updates. Note the spelling `fetch_softwares`, with a final s. The plugin connects Trainual to Claude so you can search your training, operations, and performance data, and access through it follows your Trainual permissions.